**Getting Claude's tool arguments into my own Go struct**

*My weather tool takes a city. I have a struct ready for it but can't work out the path from the response to filled-in fields.*

It takes two steps in the Anthropic Go SDK. Every item in `resp.Content` is a `ContentBlockUnion`, and a type switch on `block.AsAny().(type)` identifies the actual variant. In the tool-call case, `variant.JSON.Input.Raw()` returns the input as a raw JSON string, which you decode with `json.Unmarshal`:

```go
for _, block := range resp.Content {
    switch variant := block.AsAny().(type) {
    case anthropic.ToolUseBlock:
        var in struct {
            City string `json:"city"`
        }
        if err := json.Unmarshal([]byte(variant.JSON.Input.Raw()), &in); err != nil {
            log.Fatal(err)
        }
        fmt.Println(in.City)
    }
}
```

Text replies arrive through the same switch as `anthropic.TextBlock`.